Not every Medicaid benefit is covered by a state's main manual index. Alaska's HCBS/PCS policy belongs to DSDS, and the HCBS (home- and community-based services) waivers for Wyoming are found on health.wyo.gov. Both Wyoming and Idaho hand pharmacy to a pharmacy benefit manager, with Idaho's at idaho.fhsc.com. Such carve-outs are written into the notes column of `STATES.md`, the state scrape checklist used by the fraud-detection skill in Anthropic's `anthropics/healthcare` repository.